**How do I limit Claude analytics reports to one project?**

Both Usage and Cost Analytics API endpoints, `GET /v1/organizations/analytics/usage` and `GET /v1/organizations/analytics/cost`, accept filters. `products[]` takes `messages_api`, `message_batches_api` or `managed_agents_api`, while `api_key_ids[]` and `workspace_ids[]` narrow by key or workspace:

```
GET /v1/organizations/analytics/cost
  products[]=messages_api
  workspace_ids[]=<the project's workspace ID>
```

Key and workspace filters help only where projects are already separated that way. If several projects share a key, set up per-project API keys or workspaces first, because they are a prerequisite for measuring one project's spend. Claude Enterprise organizations can't split by key or workspace.